A volunteer is packaging a terminal flashcard generator for a Linux distribution. The program is written in Rust and asks Claude for study cards through the Anthropic Rust SDK, the `anthropic` crate. Her fellow packagers prefer programs that secure their connections with the library the operating system already ships, and she has been considering a patch to the crate's source.

No patch is needed. TLS is the protocol that encrypts those connections, and the crate has a Cargo feature, an optional build switch, for choosing the implementation. The `native-tls` feature uses the system's TLS library in place of rustls. She turns it on from the project directory:

```bash
cargo add anthropic --features native-tls
```

The Rust SDK is in beta, and minor releases before version 1.0 can include breaking changes, so she records which release the package builds against.